**Q: We skipped a release and are still on Claude Fable 5. What did Claude Fable 5.1 actually bring?**

Claude Fable 5.1 (`claude-fable-5-1`) is stronger than Claude Fable 5 in six areas: long-running agentic coding, knowledge work with documents, spreadsheets and slides, multistep research, vision, long-context retrieval, and computer use.

It also adds four Claude API features:

- `effort` that can be set per message
- turn-scoped system messages using `clear_at`
- progress updates through `thinking.display: "updates"`
- content provenance

The per-token input and output price is unchanged from Claude Fable 5, at $10 and $50 per million tokens. Claude Fable 5.1 also carries three breaking changes, involving forced tool use, thinking blocks and edited history, so review those before upgrading.